An open-source project archive embedded its whole collection with `voyage-code-4` last month. Now the maintainers want a lighter index, and one of them is preparing to send every file through the API a second time.

That rerun is avoidable. `voyage-code-4` comes from Voyage AI, a third-party provider of embeddings (numerical vectors of meaning), which Anthropic does not produce itself. Voyage AI models that support multiple output dimensions generate Matryoshka embeddings. Matryoshka learning arranges coarse-to-fine representations inside a single vector, so a stored vector can be shortened directly.

The procedure has two steps. First, keep the leading subset of dimensions, for instance the first 256 of 1024. Second, normalize the truncated vectors again by dividing each by its Euclidean norm, so that each has length 1 like the vectors Voyage AI returns. For files added later, passing `output_dimension=256` gets short vectors straight from the API.